**Removing all admin-provisioned skills from Claude for Microsoft 365**

An admin who wants to withdraw every skill provisioned to the Claude for Microsoft 365 add-in can't do it by dropping the field from the bootstrap endpoint's response. The add-in treats a missing key as no change and holds on to its current skills. Removal happens only when the endpoint, which normally returns the list of admin-provisioned skills, sends the key with nothing in it, that is, an empty `skills` array (`"skills": []`).